**Letting a server explain how it should be used**

Daniel runs a Model Context Protocol (MCP) server for a library catalogue. He emails each client developer a paragraph of advice, such as searching by author before requesting a record, and asks them to paste it into their prompts. Half of them forget.

The advice belongs in the `instructions` field of the `server/discover` result. SEP-2575 ("Make MCP Stateless", created 2025-06-18) defines `server/discover` as the RPC through which a server describes itself, and its `DiscoverResult` includes:

```ts
instructions?: string;
```

This optional string holds natural language instructions on how to use the server and its features. Clients can use it to improve an LLM's understanding of the available tools, for example by including it in a system prompt. Calling discovery is optional for clients, so some may never fetch Daniel's text.

SEP-2575 is Final and preserved as history; the current MCP specification is authoritative.